**`CLAUDE_CODE_SIMPLE_SYSTEM_PROMPT=0`**

`CLAUDE_CODE_SIMPLE_SYSTEM_PROMPT`, set to `0`, makes Claude Code give every model the full system prompt. It matters for model names that Claude Code doesn't recognize, because those get a shorter system prompt. Claude Code 2.1.330, released November 20, 2026, extended that treatment to unrecognized names containing "sonnet" or "haiku", so they are handled like any other unrecognized name.

```bash
export CLAUDE_CODE_SIMPLE_SYSTEM_PROMPT=0
```